After a restaurant-ordering company changed the password on its alerts mailbox, the on-call developer noticed a new line in the log of its self-hosted Managed Agents server:

```
the server answered 535
```

That server runs menu-update agents, and its risk detection feature, which reviews sessions, sends email when a daily check finds new high-risk ones. For this mail error, the fix is in the credentials: correct `mail.username` or the mail password. The password comes from the `CMA_MAIL__PASSWORD` environment variable, so here the developer replaces the old value with the mailbox's new password. A mistyped `mail.username` would need correcting in the same way. The `check-mail` command also shows the error, and a restart of the server follows the fix.